Customer-initiated unlinking in Linked billing (Claude Platform OAuth, beta) can happen at any time from the customer's Linked platforms page, and Anthropic doesn't tell your app about it. Your product picks the moment it finds out, from three options:

- **When a request is refused:** find the cause of the refusal, then check whether the customer is still linked.
- **Before you bill:** check when the customer starts something in your product that bills them.
- **On a schedule:** check every customer.